**Q: A code reviewer says my Anthropic federation rule is incomplete without a `tid` check, or tokens from other Entra tenants could match. True?**

Matching `tid` is optional. In a v2.0 Microsoft Entra managed identity token, `tid` holds your tenant ID, but the issuer URL (`https://login.microsoftonline.com/<TENANT_ID>/v2.0`) already pins the tenant. Add a `tid` match if you want defense in depth.

The claim that must always match for Claude API federation is `aud`. In a v2.0 token its value is the client ID of the app registration that represents the Claude API audience, the `<APP_ID>` GUID. The rule's `audience` field has to equal the token's `aud` value exactly. In v1.0 tokens the claim names and values differ.